Forecasts are filed every round in the cost search for a bakery's order-parsing service on Claude, yet nobody rereads them once results arrive. The same optimism appears in each new proposal.

Those forecasts (a point estimate and an 80% interval on score and cost for each cell, or tested configuration) are meant to be checked. After each round, outcomes are compared with the intervals, and a miss means that the next round's intervals are shifted and widened. Every round then corrects the optimizer's own predictions.

One measured search shows the effect. Both round-2 cells landed just below the optimizer's intervals; it said so and re-centered. The falsifier it registered for round 3, a named outcome that would declare the lever dead, then caught the prompt lever's no-win cleanly. The bakery's developer adds a predicted-versus-measured review to the close of each round.